`MemoryTool20250818` and `ToolSearchToolRegex20251119` both come from `com.anthropic.models.messages` in the Anthropic Java SDK. They add the memory tool and regex tool search to a Claude request on the non-beta endpoint. Their builders differ: the memory tool is built with nothing set, and tool search sets a type.

```java
.addTool(MemoryTool20250818.builder().build())
.addTool(ToolSearchToolRegex20251119.builder().type(ToolSearchToolRegex20251119.Type.TOOL_SEARCH_TOOL_REGEX_20251119).build())
```